Every patch produced by a sports-league scheduling service's agent passes through an automated test suite, so failures are visible within minutes. The developer still sends each task to Claude Opus 5.5 at `high` effort, assuming anything cheaper would lose accuracy.

A pass-or-fail signal makes escalation possible: run cheaply first and re-run only the failures at higher effort, the setting that trades cost for intelligence. In Anthropic's figures from the September 19 to 20, 2026, Claude Opus 5.5 runs on its SWE-bench Pro subset, `low` first and then `high` on its failures solved 96.4% to 97.5% of tasks across run pairings for about $0.17 USD. Everything at `high` solved 94.8% to 95.8% for $0.29 USD.

The pipeline becomes three steps: attempt at `low`, run the tests, and resubmit failing tasks at `high`. The benchmark is public, so the gain needs confirming locally.